A logistics company's shipment-tracing agent uses Claude for jobs with many tool calls, and dispatchers complain about long waits with no word on progress. The developer would like to nudge Claude only when it goes quiet, but the mid-conversation instruction needed for that isn't available in their setup.

That instruction is the turn-scoped system message, which has `"role": "system"` and `"clear_at": "next_user_message"` and lasts until the next user message. Anthropic's beta pattern for quiet agents sends one after several silent tool-calling steps.

Where turn-scoped system messages aren't available, the alternative is to ask for regular updates in the system prompt. The developer writes the request there, for example a sentence asking Claude to tell the dispatcher briefly what it is doing at regular points during long work. This is a standing request, whereas the turn-scoped reminder arrives only after a run of silent steps.